**Q: Setting up SSO on our higher-trust self-hosted Claude Managed Agents deployment. Should I set `default_role` so nobody gets locked out?**

Leave `default_role` unset there. In a deployment that's dedicated to one trust level, a role should go only to the callers who are allowed at that level, because anyone holding a role can run sessions in every environment of that deployment.

For the callers who do belong, turn on single sign-on and map their groups to either the `developer` role or the `user` role. That mapping is how you separate callers inside a single deployment. The server API key reaches every environment, so it stays with administrators.